**Our Mac app with Zoom meetings built in keeps breaking and I honestly don't know where to begin looking. Is there a short list of the usual problem areas?**

There is one. For a Zoom Meeting SDK integration on macOS, the Zoom plugin in Anthropic's knowledge-work-plugins repository lists four "failure domains," or categories of failure, in its macOS Lifecycle Workflow reference:

- Auth/signature mismatch.
- Join/start parameter mismatch.
- Delegate/controller ordering issues in custom UI mode.
- Feature-level permission or role mismatch (recording, breakout, webinar).

The first concerns authentication and the signature, and the second concerns the parameters used to join or start a meeting. The third is about the order of delegates and controllers, and the reference attaches it specifically to custom UI mode. The fourth applies to individual features, where the permission or role does not match.